`client.Beta.Organization.Analytics.Apps.Chat.Projects.List` and `client.Beta.Organization.Analytics.Projects.List` are distinct beta methods in the Anthropic Go SDK (anthropic-sdk-go). The first calls GET /v1/organizations/analytics/apps/chat/projects and returns pages of `anthropic.BetaAnalyticsProjectActivity`. The second calls GET /v1/organizations/analytics/projects and returns pages of `anthropic.BetaAnalyticsSessionProjectActivity`. Their params types differ as well.

```go
client.Beta.Organization.Analytics.Apps.Chat.Projects.List(ctx context.Context, query anthropic.BetaOrganizationAnalyticsAppChatProjectListParams) (*pagination.PageCursor[anthropic.BetaAnalyticsProjectActivity], error)
client.Beta.Organization.Analytics.Projects.List(ctx context.Context, query anthropic.BetaOrganizationAnalyticsProjectListParams) (*pagination.PageCursor[anthropic.BetaAnalyticsSessionProjectActivity], error)
```